Dana runs marketing reports and is teaching herself regression on weekends. She can calculate a fit, but one odd data point wrecked a trend line and she could not say why it mattered so much. She is unsure how to ask for hands-on help.

In a chat on Claude.ai, this prompt gets Claude to build an interactive regression canvas, an empty scatter plot where she places and drags points:

```
I'm learning linear regression and I can do the formula but I don't get it. Can you give me something where I can mess with the data points myself and watch what happens to the line? I want to actually feel why one weird point can throw the whole thing off. Can you help me visualize?
```

The prompt names the topic, states the gap between computing and understanding, and uses verbs of interaction, which Claude reads as a request for something to manipulate.